**Browsing a memory store one level at a time**

By default, listing a memory store through the Claude API returns every memory beneath the chosen path prefix, however deeply nested. For a folder-style view, the listing can be restricted to direct children, and anything further down then arrives rolled up as `memory_prefix` directory markers. The setting that switches between the two is the `depth` query parameter of the beta List Memories endpoint: `0` (the default) gives the full listing and `1` gives a single level. No value above `1` is allowed.